**Q: My understanding is that Anthropic recommends starting a Claude rollout with a limited group of keen employees. Have I got that right?**

That matches what Anthropic says. According to its on-demand webinar "Enterprise Readiness: A CISO's Guide to Deploying Claude," the strongest enterprise rollouts start with an organization's innovators. The webinar also holds that the strongest programs run a scoped beta, a trial with defined limits, with internal early adopters.

Anthropic places the scoped beta under the topic of how successful rollouts scale, and the webinar sets out to explain why the strongest programs take this route. The same topic includes how to move from chat to Claude Code without losing visibility.